A sheet-music transcription app needs every small mark in a scan, so it sets `"oversized_image": "error"` to be told when a page is too large. After the developer names backup models, scans that passed before start returning the error.

Server-side fallback, the beta Claude API feature (header `server-side-fallback-2026-07-01`) that retries safety-classifier refusals, checks such images up front against every model in the `fallbacks` list, not only the requested one. The target size given in the error fits all of those models, so the app can prepare the scan once at that size and resend it.

With `"fallbacks": "default"`, where the refusal's category selects the model, the handling differs: default routing drops any model that would resize the image.